The claude-desktop-buddy desk pet is an example device that Anthropic built on ESP32 for the Bluetooth Low Energy link in the Claude desktop apps. It lives off permission approvals and interaction with Claude. The pet sleeps when nothing is happening and wakes when sessions start. When an approval prompt is waiting, it gets visibly impatient, and the user can approve or deny right from the device.